Lena, who packages software for a parks agency, built the configuration by hand and deployed it to a test machine. The right login screen opens, but it displays `Gateway login is required by your organization's policy`.

That message on Claude Code's **Cloud gateway** screen has a specific likely cause: the `forceLoginGatewayUrl` key is missing or empty in the managed settings, the system-level configuration that connects the Claude Code command-line tool to Claude for Government (where it is in early access). The key holds the agency's gateway address.

Lena adds the address to the same managed settings that she already deployed, next to `forceLoginMethod`, substituting her agency's host:

```json
"forceLoginMethod": "gateway",
"forceLoginGatewayUrl": "https://<claude-for-government-host>/gateway-api"
```

She then restarts Claude Code. On a correct setup, the **Cloud gateway** screen shows the gateway address, and the user presses **Enter** to connect.